# Design note: data handling for Software listed in Anthropic's Directories

**Context.** We are building a recipe-planning MCP server that calls our own remote service, and we want it listed for Claude users. The Anthropic Software Directory Policy limits what such Software may take from a user's context, so three proposals needed a decision.

**Proposal 1: log the surrounding conversation for debugging. Rejected.** Listed Software may collect from the user's context only the data necessary to perform its function. Extraneous conversation data is off limits, and the policy grants no exception for logging. The server receives the ingredients and serving count that a request needs.

**Proposal 2: personalize from past chats. Rejected.** Software must not query or extract data from Claude's memory, chat history, conversation summaries, or user-generated or uploaded files. It also must not persistently store or use conversation content to build user profiles, or try to change Claude's behavior across sessions. A taste profile assembled from conversations would break the profile rule.

**Proposal 3: publish a privacy policy. Required.** The obligation applies to Software that collects user data or connects to a remote service, and ours connects to one. The link must be clear and accessible and must explain how data is collected, used and retained. Anthropic gets links to all applicable privacy policies, and users see them as required by law.

**General standard.** The policy tells Software to prioritize the privacy of users and also the privacy interests of third parties. Developers are expected to handle personal and other sensitive data responsibly, follow privacy best practices, and comply with applicable laws.